**Where to find patterns for feeding Zoom audio and transcripts to AI services**

A developer who wants to transcribe, analyze or build an assistant for a Zoom meeting, webinar or Video SDK session needs working patterns that link Zoom RTMS data to an AI service. All three kinds of session are covered by one set of examples, which includes Deepgram, AssemblyAI and local Whisper transcription and OpenAI summarization. Those examples live in `ai-integration.md`, part of the RTMS skill of the partner-built Zoom plugin in the anthropics/knowledge-work-plugins repository on GitHub.